**When tolerating cache misses is no longer enough**

Some teams accept that tweaking a system prompt mid-conversation will miss the prompt cache, since a miss is all that caching does in response. That habit carries a heavier penalty once the application returns thinking blocks to a Claude model with preserved thinking, for example Claude Opus 5.5. There, the same tweak leaves the thinking after it invalid. The mechanism responsible is the prefix check, which compares the `system`, `tools`, and messages that came before each thinking block.